The ShipBob connector is a listing in the Claude marketplace that links Claude to a merchant's ShipBob account. It gives Claude live access to four kinds of fulfillment data: orders, inventory, products and shipments. That access covers every channel and every fulfillment center on the account. The listing's tagline summarizes the scope as "Your orders, inventory, and shipments from any prompt."